**We deploy Claude Desktop through Microsoft Foundry with chat on and Cowork off, and we never set desktopHome. Nothing should change for our users, correct?**

That belief is mistaken: your users now get Claude Cowork too. In current versions of Claude Desktop used through Amazon Bedrock, Google Cloud, or Microsoft Foundry, an unset `desktopHome` setting now reads as `standard`. The value `standard` turns on unified Claude, which combines chat and Cowork in one message box. Anthropic's Claude changelog calls out exactly your case for admins: a configuration that had chat on and Cowork off now gives its users Cowork as well.